**`--name` and automatic session names in Claude Code**

`--name` sets the name of a Claude Code session upfront, when the session is launched from the CLI:

```
claude --name "auth-refactor"
```

Claude Code also names sessions automatically. After plan mode (the planning mode that Shift+Tab cycles into), Claude gives the session a name based on what the user is working on.